A data-pipeline assistant has a Java class named `S3Upload` registered for Claude to call through the beta `addTool()`. Its dispatcher waits for `s3_upload` and never matches. The Anthropic Java SDK builds a tool name from the class's simple name by lowercasing all letters, and the neighbors of each uppercase letter determine whether an underscore precedes it:

* If it follows a lowercase letter, an underscore is added, so `ParseJSON` gives `parse_json`.
* If it follows an uppercase letter and precedes a lowercase one, an underscore is added, so `MyJSONParser` gives `my_json_parser`.
* Anywhere else, including after a digit, nothing is added, so `S3Upload` gives `s3upload`.

The `U` in `S3Upload` comes after the digit `3`, which puts it in the last case. The dispatcher should compare `toolUseBlock.name()` with `"s3upload"`, because Claude's tool calls carry the converted name. Annotating the class with `@JsonTypeName` is the way to choose another name.